**Decision guide: raise, remove or keep a session budget on Amazon Bedrock**

A Claude Managed Agents session on Amazon Bedrock (beta) can have a budget, an enforced ceiling on its spend. The `budget` field of `POST /anthropic/v1/sessions/{session_id}` offers three choices, available until the session is terminated.

**Replace it with an object** when the session needs more room but should stay capped. This works only for a session created with a budget. Pick a `max_list_cost` above the list cost consumed so far, since a value at or below it returns a 400 error. Budget amounts are in cents, so "500" means $5. The same error status appears if the session has used a model that has no list price.

**Remove it with `null`** when no ceiling is wanted any longer. Neither of those two checks applies to `null`. The removal is one-way: a removed budget cannot be re-added. On a session with no budget, `null` has no effect.

**Omit the field** when only the title, metadata or agent configuration should change.

A session created without a budget cannot gain one later, so that decision belongs at creation.

Expect work to resume after a change. Whatever the budget had stopped restarts without the client sending a new event. If the session has an `s3_mount` or `s3_object` resource, the restart also launches the sandbox when none is running. A failed launch does not fail the update. In such a session, watch `session.error` events, which report failed mounts or copies and a `working_directory` that cannot be created, and may report other causes.